Get User (`GET /v1/organizations/users/{user_id}`), the Claude API endpoint that retrieves an organization member by user ID, has an example 200 response with six fields: `id`, `added_at`, `email`, `name`, `role` and `type`. The example JSON body looks like this:

```json
{
  "id": "user_01WxYzAbCdEfGhJkMnPqRsTu",
  "added_at": "2024-10-30T23:58:27.427722Z",
  "email": "user@example.com",
  "name": "Jane Doe",
  "role": "admin",
  "type": "user"
}
```